`Skill(name)` is the entry to add to `permissions.allow` so that a skill can run unattended in Claude Code's scheduled tasks and in `/loop`. It became necessary for certain skills in Claude Code 2.1.325, which changed scheduled tasks and `/loop` to ask before running any skill that declares `allowed-tools` or hooks. Without the allow entry, such a skill is preceded by a question to the user.